`GET /credentials/{credential_id}` can succeed on a Claude Tag Bundle credential while `POST /credentials/{credential_id}` and `DELETE /credentials/{credential_id}` both fail with `400`. That pattern appears when the credential's `read_only` field (Java, PHP: `readOnly`; C#, Go: `ReadOnly`) is `true`, which leaves edits and deletion to people working in claude.ai. The Claude Tag API (beta, Claude Enterprise organizations only) labels the failure `credential_read_only`.